**Getting a database running in a Claude Code cloud session**

Tests that need a local database will find nothing running when a Claude Code cloud session begins, even though no installation is required. Tell Claude in your prompt which service to bring up. A request for the Redis service leads Claude to run `service redis-server start`, and a request for the PostgreSQL service leads it to run `service postgresql start`. Both databases ship among the session's pre-installed tools in a stopped state.